The web framework behind a property-management dashboard starts every account connection with a submitted form. As a workaround, a developer attached a click script to a plain link so that it posts a hidden form.

The script isn't needed. The Claude button in Claude Platform OAuth (a prerelease Beta Service that might not be suitable for production use) is a link by default, `<a class="claude-button">`. For a route that needs a form submission such as a `POST`, it becomes a submit button inside a form whose action is that route. The logo and words stay as they were, and the same styles apply. For Linked billing:

```html
<form action="/claude/billing/link" method="post">
  <button type="submit" class="claude-button">
    <!-- the logo <svg> goes here -->
    Link your Claude organization
  </button>
</form>
```

If the Content Security Policy has a `form-action` directive, it must list `https://auth.claude.com`, since the route redirects there.